A teammate has submitted a replacement credential for one Slack channel, yet the channel hasn't moved over to it. In Claude Tag this is expected whenever the credential arrived through a setup link sent from the place's connect form, either for a custom connector or for a credential replacing another. The changeover is a manual step: after the link is used, an Owner or Claude Tag Admin selects the new credential for that workspace or channel in the **Assign access** area of the connector's page.